**I want to register my own KMS key with my Anthropic organization. What's the actual HTTP call?**

Use the Create External Key endpoint of the Claude API: send a POST to `https://api.anthropic.com/v1/organizations/external_keys` with a JSON body. The call creates an external key config, a record owned by your organization that identifies a key held in AWS KMS, Google Cloud KMS or Azure Key Vault. A typical curl request carries three headers: the JSON content type, `anthropic-version: 2026-10-21`, and your API key as a Bearer token.

```bash
curl https://api.anthropic.com/v1/organizations/external_keys \
    -H 'Content-Type: application/json' \
    -H 'anthropic-version: 2026-10-21' \
    -H "Authorization: Bearer $ANTHROPIC_API_KEY" \
    -d '{
          "provider_config": {
            "kms_arn": "arn:aws:kms:us-east-1:111122223333:key/abcd1234-5678-90ab-cdef-000011112222",
            "type": "aws"
          },
          "user_profile_id": "uprof_01SDCCSbTxrXDpWc1phhtcfK"
        }'
```

This body binds the key to one customer's user profile, and that binding is permanent.